One spreadsheet-formula request out of eighteen failed when a developer tried a cheaper Claude API configuration for her formula-writing add-in, and she is about to throw the change away. A single flipped case is not grounds for reverting, nor would it be grounds for keeping. Her small eval can decide the fate of one cost lever (one change meant to cut spend), but only if she repeats the trials, within the approved measurement budget, until the difference clears the noise.

Releasing the final configuration to all users is held to a higher standard. The published bar for a production cutover is around fifty eval cases, with at least five trials for each configuration. Her eighteen cases are acceptable for lever-by-lever decisions, and the set needs to grow before the cutover decision rests on it.